An engineering manager named Tomasz has two people asking for training on writing instructions for language models. One is a senior developer who has already worked through a hands-on prompting tutorial. The other has never written a prompt. Tomasz wonders whether the same material suits both.

Anthropic's "Real world prompting" course, in the anthropics/courses GitHub repository, states its audience. It is designed for experienced developers who have, in Anthropic's words, "already dipped their toes into the world of prompt engineering", and particularly for those who have completed Anthropic's "Prompt engineering interactive tutorial". The senior developer fits that description and can take the course now. The newcomer lacks that prior exposure, so Tomasz points them to the interactive tutorial first, which Anthropic strongly recommends finishing before continuing with "Real world prompting".